`order_by=updated_at` on the Compliance API's List chats endpoint makes changed Claude Enterprise chats reappear ahead of a saved cursor (the persisted `last_id`). Three events cause this: the chat receives a new message, it is moved into or out of a project, or it is deleted in claude.ai. Other edits, such as a rename, are not guaranteed to resurface a chat. Because of these reappearances, results should be processed idempotently, keyed by chat `id`.